**Have the kubectl commands ready before rotating**

Speed matters when swapping the token of a manually provisioned MCP tunnel on Claude Platform (research preview), because invalidation is immediate while the cluster update is not. In between, an evicted, drained or OOM-killed pod comes back holding a token that no longer connects. These commands close the window:

```bash
kubectl -n mcp-tunnel create secret generic mcp-tunnel-token \
  --from-literal=tunnel-token='eyJ...' --dry-run=client -o yaml | kubectl apply -f -
kubectl -n mcp-tunnel rollout restart deploy/mcp-tunnel
```

What opens it is **Rotate token**, on the Console's tunnel detail page. Programmatic access lets the Helm chart rotate atomically instead.